**What members see after a Microsoft 365 permission is revoked**

Revoking a Microsoft Graph permission from the Microsoft 365 connector doesn't by itself stop Claude from trying the tool that relies on it. A member who wants Claude to stop trying can switch that particular tool off in their own Microsoft 365 settings. If the tool stays on and Claude attempts to reach a resource with the revoked permission, the result is a "Failed to call tool" error.